**On-call runbook: a Claude Managed Agents session finished but the expected file is missing**

*Access.* This procedure uses the Console session viewer, reached through the sidebar under **Managed Agents** and then **Sessions**. It is limited to Developers and Admins, so anyone in another role should hand off to someone who holds one. No code for parsing the event stream is needed.

*Step 1: check what exists.* Open the session's Inspector panel and select Resources. Look for the file among the `/mnt/session/outputs` entries. The same tab shows the inputs: mounted files, repos, memory stores with per-session memory changes, and skills under `/workspace/skills`. Confirm that nothing the agent needed is absent.

*Step 2: look for failing tools.* The Tools tab lists every configured tool with call counts, failures and median duration. Jump to a call from any tool that shows failures.

*Step 3: check each thread.* The Threads tab reports status, context size and cost per thread and charts context size for the current one. Switch threads to examine each in turn.

*Step 4: read the transcript.* It is grouped by model request, with thinking, tool inputs and results, and streaming text. Type the filename or tool name into **Filter events**, which matches ID, type, tool name or text, and press Enter to move between matches.

*Step 5: write it up.* Copy or download the transcript as JSON, remembering that the export is filtered whenever a filter is active. Append `?event={event_id}` to the session URL so that the error report links directly to the relevant event.